Some organizations distribute Claude Code settings one key at a time and not as an `env` block. They can still configure a corporate launcher, because the path that would go in `CLAUDE_CODE_PROCESS_WRAPPER` can be given as an ordinary top-level key:

```json
{"processWrapper": "/opt/corp/launcher"}
```

If a machine ends up with the variable as well as the key, the variable's value is the one used. Releases older than v2.1.210 treat the key as unknown, apply no launcher, and stay silent, so v2.1.210 is the minimum for `processWrapper`.